Cash flow and currency fluctuation each have their own tools in a Claude marketplace plugin for subscription analytics. Currency is handled by `currency_fluctuation` and `currency_fluctuation_summary`, while cash flow is handled by `cash_flow`, `cash_flow_summary` and `cash_flow_analytics`. Both groups include a tool ending in `_summary`. These five tools come with the ChartMogul plugin.